`/setup-zoom-oauth` is a slash workflow in the partner-built Zoom plugin for Claude, kept in Anthropic's knowledge-work-plugins repository on GitHub. It is implemented as a skill, defined in `partner-built/zoom-plugin/skills/setup-zoom-oauth/SKILL.md`. Its stated job is to "Implement Zoom authentication correctly." The skill's description names five occasions for using it: setting up app credentials, choosing an OAuth grant, requesting scopes, handling token refresh, and debugging auth failures.